# Code review: a version pin too old for the features in the pull request

**Change under review.** The pull request describes an agent built on the Anthropic Python SDK that uses `claude-opus-5`, the `code_execution_20260120` tool, the 20260318 web fetch tool, mid-conversation tool changes and the browser use toolset. It sets this requirement:

```diff
-anthropic>=0.96.0
+anthropic>=0.110.0
```

**Comment 1: code execution is covered.** Support for `code_execution_20260120` was added in 0.110.0 on 2026-06-18, which explains the new floor.

**Comment 2: web fetch is not.** The 20260318 web fetch tool gained support in 0.113.0 (2026-06-29).

**Comment 3: the model is newer than the pin.** The old floor matched `claude-opus-4-7`, added in 0.96.0 (2026-04-16). The proposed floor also includes `claude-opus-4-8` from 0.105.0 (2026-05-28) and both `claude-mythos-5` and `claude-fable-5` from 0.108.0 (2026-06-09). It predates `claude-sonnet-5`, added in 0.114.0 (2026-06-30), and `claude-opus-5`, added in 0.120.0 (2026-07-24).

**Comment 4: tool changes span two releases.** Blocks for adding and removing tools, plus `tool_change` events, came in 0.120.0. The `mid-conversation-tool-changes-2026-07-01` beta was added in 0.121.0 (2026-08-07).

**Comment 5: the toolset sets the real floor.** The browser use and computer use toolsets were added in 0.124.0 (2026-08-19), the release that also made the Files and Skills APIs generally available.

**Requested change.**

```
anthropic>=0.124.0
```